**Does a new retention period cover old messages or only new ones?**

*I assumed edits to our custom conversation retention period apply going forward only. True for Compliance API local sessions?*

Only partly, because the change works in two ways for local sessions (Claude Enterprise sessions on users' machines).

Visibility follows the current setting. The moment the period changes, the endpoints stop returning activity older than the organization's current period, including activity captured earlier.

Storage follows the setting at capture. Each message is stored for the period in effect when it was captured. If a message was captured under a 90-day period and has since expired, raising the period to two years does not restore it. Only a period set for chats or for all data counts here.